"Metrics deep-dive to narrative" is a Claude Academy use case for product teams, built on Claude Cowork and listed at 10 minutes. It addresses three questions about a product metric: what moved, why it moved, and which shipped change caused it. Claude looks for the anomaly in the data, segments until the driver is isolated, and compares the result with what shipped in the same window. The output is a written "what happened and why" narrative accompanied by charts.